A corporate strategist is profiling a founder-led manufacturer whose shares are not listed, and he asks what pricing context the profile can offer. In the Corporate Development (Corp Dev) tear sheet from S&P Global's plugin, Valuation Context has two parts: trading multiples, which set a public company against its peers, and precedent transactions, which are recent deals involving peers or the same sub-sector. For private companies the instruction is to skip trading multiples. Precedent transactions are still considered useful, data permitting. His profile would therefore omit the trading multiples table and show past deals if the M&A tools return them, or a note that the data is not available if they do not.